# Worked example: sizing the edits in an NDA triage

Suppose an inbound NDA departs from a team's playbook in three places, and it is triaged with the nda-review skill from Anthropic's commercial-legal plugin (repository anthropics/claude-for-legal). The skill's default is the smallest edit that reaches the playbook position.

**A number is off.** The draft reads "twelve (12)" and the playbook calls for twenty-four. The skill prefers a word-level change over a phrase-level one, so the edit is "twelve (12)" → "twenty-four (24)". Its order of preference continues upward: a phrase before a sentence, a restructured subclause before a replaced sentence, and a sentence before the clause.

**A phrase falls short.** Where the text says "paid by the Buyer", inserting two words gives "paid and payable by the Buyer", and the sentence is otherwise untouched.

Both fixes can appear in the Executive Summary, which the skill limits to simple, mechanical actions: strike, delete, or replace a word or phrase.

**Section 4 needs new language.** Here the skill's complexity filter applies. If fixing an issue would mean drafting new language, restructuring a clause or inserting substantive new provisions, Claude is told not to attempt it and to write instead:

```
Section 4 — route to Legal for review.
```

For redlines generally, the skill reserves whole-clause replacement for one condition: the counterparty's version is so far from the team's position that surgical edits would be harder to read than a fresh draft. The transmittal, meaning the note sent with the redline, should then disclose the replacement. The skill's sample wording is: "We've replaced §8.2 rather than marking it up because the changes were extensive. Happy to walk you through the delta."